Someone at a podcast hosting company picked "three days" as the grace period for late events, and a reviewer asks where the number came from. The tool compares stored Activity Feed attestation activities with the Compliance API's Security posture endpoint results.

The right figure is 15 days, the reach of the feed's daily re-read. It governs two decision-table rows. For both, read the feed again, then store and flag a placeholder (a stand-in for the missing activity) only if nothing arrives within the 15 days. The clocks start differently:

- Row 10, where the response shows an attestation that your store lacks: count from `attested_at`.
- Row 11, where `status` is `failed`, `current_value` is `null`, and your store lacks a `control_failed` attestation: count from the first run that shows the `status`.

On your first run for an organization, store the placeholder at once, with no review.